`Content-Type`, `x-api-key`, `anthropic-version`, `anthropic-beta` and `anthropic-workspace-id` make up the five documented request headers for calling the Claude API with cURL or raw HTTP.

- `Content-Type` is required and set to `application/json`.
- `x-api-key` holds the API key for authentication.
- `anthropic-version` is required and gives the API version, `2026-10-21`.
- `anthropic-beta` carries beta feature IDs and is required for beta features.
- `anthropic-workspace-id` carries a `wrkspc_...` value and is required for a key scoped to the whole organization, though Admin API requests refuse it.